**Will bumping `anthropic` to 1.x bring `claude-2.1` back to life?** Our summarizer calls the old Text Completions endpoint and has been returning 404. My guess is that our 0.x Python SDK is too old to reach the model.

The SDK's age is not the cause. `claude-2.x` and `claude-instant-*` are retired models, and a request that names one gets a 404 from any version of the `anthropic` Python SDK, 0.x or 1.x. Code written for Text Completions usually pins one of them, which is why the two problems tend to appear together. The upgrade adds a separate task: 1.x removes `client.completions.create()`, so the call has to move to `client.messages.create()`. You need both changes, the port to Messages and a model that is still served.